`go get github.com/anthropics/anthropic-sdk-go/v2` adds the Anthropic Go SDK to a Go module, and that SDK includes support for Claude Managed Agents. After installation, code imports the root path, whose package name is `anthropic`. Programs that set client options, such as an explicit API key, also import the `option` subpackage. Both import paths contain the `/v2` segment.

```bash
go get github.com/anthropics/anthropic-sdk-go/v2
```

```go
import (
    "github.com/anthropics/anthropic-sdk-go/v2"
    "github.com/anthropics/anthropic-sdk-go/v2/option"
)
```